**A review that no longer matches the call**

The server's review in Claude Code's auto mode applies to the input it saw. If a hook or a mod alters that input afterward, what would execute differs from what was checked, and auto mode denies the call without having ruled it unsafe. The effect can spread to subsequent calls in that Claude response, whose denial begins `another call in this response was changed after auto mode reviewed it`. The altered call itself is denied with `a hook changed this call's input after auto mode reviewed it`.